**Q:** I tuned my prompt while the Claude model was running at a higher effort setting, then dropped effort to save money. Will the prompt still perform?

**A:** It may not. Your winning prompt was selected at the earlier effort point, where the model had rich thinking to work with, and the direct interaction between prompt and effort has not been measured. A prompt that won there isn't guaranteed to hold at lower effort. The insurance in an eval-driven cost-reduction search is the joint confirm: a pre-registered run that tests model, prompt and effort as one configuration, re-sampling effort around the chosen point at n>=3, on held-out cases where they exist. Run that before adopting the lower setting.